Tomás works the counter at an instrument shop, where one customer asks about Ableton Move, the next about Push, and another about Note or Live. He wants to know whether Claude can consult the right manual for each product.

The Ableton Knowledge plugin, made by Ableton and listed in the Claude marketplace, has four manual-search tools, each named for a product:

```
search_live_manual
search_push_manual
search_move_manual
search_note_manual
```

The names cover Live, Push, Move and Note, the four products his customers bring up. Tomás asks Claude his question, and Claude searches product manuals, among other Ableton material, for a relevant answer. The plugin's listing calls it an experimental prototype whose results may be incomplete, outdated or incorrect, so anything important he passes to a customer should be checked against official documentation.